Hana builds mobile games and keeps Claude Code sessions on a desktop, on a laptop and in the cloud. She likes it when the sessions on her desktop update each other unprompted. Last week, though, a half-formed idea was sent to the laptop session that was preparing a release, and she would have liked to see it first.

The feature at work is Claude Code's cross-session messaging, in which Claude can decide to send text to another of her sessions without being asked. The setting that fits is `isolatePeerMachines`. When Hana sets it, Claude Code requires her approval before Claude's messages go beyond the current machine. That covers the two off-machine routes, which both pass through Anthropic servers: sessions on her other machines, reached over Remote Control, and sessions in the cloud.